**Large payloads need a second look after moving to Google Cloud**

A big Messages or Token Counting request that the Claude API accepts may be too large once it is routed through a Google Cloud project, because those two request types have a lower size limit there. Nothing else about the payload changes: the body, the streaming behavior, the response and the `anthropic-version` and `anthropic-beta` headers are identical. Besides that limit, only the base URL, authentication and workspace handling set Claude Models on Google Cloud (Anthropic managed) apart.